**Q: What tools does Claude get from the Google Cloud BigQuery connector?**

Five. The Google Cloud BigQuery connector for Claude, listed in the Claude marketplace on claude.com, provides these tools:

- `list_dataset_ids`
- `get_dataset_info`
- `list_table_ids`
- `get_table_info`
- `execute_sql`

The names fall into three groups. Two refer to datasets (`list_dataset_ids` and `get_dataset_info`), two refer to tables (`list_table_ids` and `get_table_info`), and one refers to SQL (`execute_sql`). The dataset pair and the table pair follow the same naming pattern, with one `list_` tool ending in `_ids` and one `get_` tool ending in `_info`. The marketplace listing gives the five tools by name under its Tools heading.